**Q: I'm curious how GC AI's legal platform works underneath. Is it one model handling a whole legal task from start to finish, or is the work split up somehow?**

It can be split up. GC AI is a platform that in-house legal teams use to research questions, review contracts and draft documents, with Claude powering its intelligence layer. According to the Claude customer case study on the company, GC AI's architecture now supports coordinated multi-agent workflows, in which specialized agents each handle a different part of a task. The case study names three such parts: retrieving the relevant statutes, analyzing documents, and synthesizing the findings into structured legal analysis.